"Claude Code Advanced Patterns," an Anthropic webinar offered on demand, includes a topic on MCP integrations, which are connections between Claude Code and a team's internal tools and services. The webinar covers how to wire Claude Code to those internal services with MCP. It also takes up a related judgment call: recognizing when a custom tool is worth building and when a script will do the job.